A larger team and significantly higher year-end ambitions were the next steps planned for Delivery Hero's autonomous software delivery agent, the Claude customer story on the company reports. The project had started small, with a principal engineer and two staff engineers working as a self-funded virtual team, and it ended Q1 2026 at 18 times its original goal for merged pull requests. That agent is Herogen, and the executive set to expand its team was Rodrigue Schäfer, Delivery Hero's Vice President of Platform.